A block entry narrowed by `methods` or `path_patterns` refuses only part of a host's traffic in Claude Tag, and it has two weaknesses. It is less dependable, because the service might offer the same action through a different method or path. It can also make some tools fail, since Agent Proxy decrypts requests to the remainder of the host, as it does for an allow entry. Block the entire host when you can. Block entries live in a Bundle and are managed through the beta Claude Tag API, which only Claude Enterprise organizations can use.